**Q: I'm new to this rollout. When and how should I push Claude Code's configuration to devices for Claude for Government? Can it wait until people have installed and tried the tool?**

Push it first. Claude Code, which is in early access in Claude for Government, depends on managed settings, meaning administrator-enforced settings that send users to your agency's sign-in. Deliver them before users start Claude Code for the first time, so that the very first launch opens the **Cloud gateway** screen.

Use your device management system for delivery wherever you can, and pick one location for each device. The settings are enforced only from a system file (`managed-settings.json`), a macOS configuration profile, or a machine-level Windows policy. Values for the same keys in a user's own settings cannot override them.